Claude for PowerPoint and Claude for Word each handle a part of customer-ready proposal work, according to Anthropic's Claude for sales page. Claude for PowerPoint builds the proposal in the team's template, drawing on the Gong call transcript, the account brief, and the team's pricing. Claude for Word drafts the RFP response from the team's answer library, with tracked changes for review.